A small team runs a recipe app with no separate object storage, so their MCP server will take photos from Claude on one of its own routes. They worry that the server's JSON parser will try to read the image bytes.

Claude's file transfers, built on the experimental `io.modelcontextprotocol/files` extension, handle this through the upload target, the entry that tells Anthropic's servers where to send a file. Each target sets `fileId` to the `id` of the file from Claude's first call. Claude sends a `PUT` unless the target sets `method` to `"POST"`. Because the MCP server takes the upload itself, the target lists `Content-Type: application/octet-stream`, so the JSON parser leaves the body alone:

```json
{
  "fileId": "file-1",
  "url": "https://upload.example.com/u/01JD3V7K2M?sig=...",
  "method": "POST",
  "headers": { "Content-Type": "application/octet-stream" },
  "credentials": "omit"
}
```

Breaking changes to the extension are expected.